**Links in saved answers that still work next year**

A help desk stores Claude's cited answers and shows them to later visitors. Each citation repeats exactly the address the application supplied with the retrieved passage, so a temporary link or an opaque path ends up in front of readers. If one pipeline sends full URLs and another sends bare file names, the displayed references also look mismatched. The recommended remedy in the Claude API is clear, permanent URLs written in one consistent format everywhere in the application, supplied in the `source` field of each `search_result` block.

```json
"source": "https://docs.company.com/api-guide"
```